**The overlap between Foundry's Azure and Anthropic hosting**

Microsoft Foundry's two hosting options, Azure and Anthropic, have seven adaptive thinking models in common: Claude Opus 5.5, Claude Opus 5, Claude Opus 4.8, Claude Sonnet 5.6, Claude Sonnet 5.5, Claude Sonnet 5, and Claude Haiku 5.5. Each is supported through the Messages API on either host. Adaptive thinking is the Claude feature that replaces a fixed token budget with the model's own per-request decision about whether and how long to reason.